**Q: My manager figures that since the agents do the typing, each of us should spin up as many Claude Code sessions as possible from day one. Is that what Anthropic recommends?**

No. Anthropic's AI-native SDLC playbook, published August 21, 2026, calls two or three parallel sessions per engineer a sensible starting point. A parallel session is a full Claude Code instance working a separate task in its own git worktree, and the engineer has to steer and review every one of them. The playbook puts the practical ceiling at the number of streams one person can review properly. Its rule for growth follows from that limit: add sessions only while review is keeping up.